**How plugins reach people in a Claude organization**

A plugin marketplace is a curated collection of plugins that the owners of a Claude Team or Enterprise plan distribute to everyone in their organization. The owner creates the marketplace, adds plugins to it, and controls exactly which ones members can see and use. A distributed plugin appears in three places: chat (on the web and in the Chat tab of Claude Desktop), Claude Cowork, and Claude Code sessions where the member signs in with the same Claude account.

Management happens in Organization settings > Plugins & skills. Owners and Primary Owners can work there on both plans. Enterprise plans add one more group: members whose custom role includes managing the organization's libraries. Marketplaces also have a prerequisite, which is that Cowork and Skills are both enabled for the organization.

An organization that builds its own marketplace fills it in one of two ways. Manual upload takes individual plugin ZIP files through the admin UI and suits quick iteration, one-off tools, or teams that keep no plugins in Git. Repository syncing connects a private GitHub or GitLab repository and suits several developers collaborating, or updates under version control. The two approaches can run side by side.

Plugins can also start with users. A member who builds a plugin can share it with specific colleagues or groups, or submit it to be published to the organization's library. The "Policy" tab of Plugins & skills holds the settings that control sharing and publishing, and submitted plugins are reviewed on the "Requests" tab.